Marta is in a dispute inside a Model Context Protocol (MCP) Working Group. The person on the other side works for a company that also employs some senior project members, and she worries that whoever settles the matter will be a colleague of her opponent.

She starts with SEP-2148, the MCP Contributor Ladder (a Specification Enhancement Proposal created 2026-01-15, Final status), which lists who receives escalations and on what timeline. The detailed procedure for Working Group and Interest Group disputes is not defined there. SEP-2148 leaves it to its companion, SEP-2149 (MCP Group Governance and Charter Template), in §1.5. That procedure includes designating a Core Maintainer without shared organizational affiliation to resolve the issue, which addresses her concern. For the steps of her case, Marta should follow SEP-2149 §1.5.